Retention that was switched on for one model doesn't always stay limited to that model. On Amazon Bedrock, an account's existing retention can extend to Claude Opus 5.6 as well, and the rules on who may use the model in AWS GovCloud (US) should be read ahead of the switch. On cloud platforms generally, turning retention on might be a step still to do. Behind all of this is the 30-day data retention requirement of Claude Opus 5.6, which follows the model onto cloud platforms and exempts only organizations eligible for zero data retention (ZDR).